**Q: We keep a lot of team notes in Slack canvases, and I'm curious how far Claude can go with them. I think it can edit an existing one as well as make a new one. True?**

True, going by the tools that the Slack connector lists in the Claude marketplace. Three of its 11 tools concern canvases: `slack_create_canvas`, `slack_update_canvas`, and `slack_read_canvas`. As the names indicate, one creates a canvas, one updates a canvas, and one reads a canvas. The listing's short description mentions only creating canvases, so the update and read abilities show up in the tool list rather than in the summary line.